In a container on a WSL2 kernel, or in WSL with interop off or a non-English Windows, Claude Code's Windows registry query can fail for an entire session, leaving critical-path `rm` commands with their usual prompt or denial. Enabling interop addresses the interop case; in the others, you run the removals yourself. The registry matters because on Windows and WSL it must answer, even where WSL takes no settings from it, before `CLAUDE_CODE_EVEN_MORE_DANGEROUSLY_SKIP_PERMISSIONS` works. That `bypassPermissions` mode variable needs v2.1.311 or later and fits only isolated environments you can afford to lose.